**How Capitec let Claude near production databases, step by step**

Capitec, a South African bank, followed a deliberate order when it introduced Claude. The steps below describe its set-up as it stood at the time of the Claude customer case study on the bank.

1. **Protect before creating.** Capitec made its backbone safe for AI before building anything with AI. Group CIO Andrew Baker described the focus as "asset protection" rather than "asset creation."
2. **Build on an existing split.** The bank's rebuild on Amazon Web Services (AWS) had already divided systems that write data from systems that read it. Capitec's own engineers based the guardrails on that division.
3. **Keep models away from writes.** No model could reach a system that writes data. Claude queries read replicas, the read-side copies of the databases, instead.
4. **Check the cost of every query.** Each query passes through a proxy that Capitec built and open-sourced. The proxy estimates what the query will cost and rejects anything too expensive.
5. **Apply it across the estate.** The arrangement protects 600 production Amazon Aurora PostgreSQL databases. "It can't drop tables, it can't delete, it can do nothing, and it cannot shock our ecosystem," Baker said. "We've never had an incident caused by AI to date."
6. **Open up tool choice afterward.** With the guardrails in place, staff picked their own tools. Engineers chose Claude Code, and many had been asking for it before the bank rolled it out. In Baker's words, "From a software development perspective, Anthropic was way ahead. The decision to use Claude wasn't even a decision."